Nobody has to wait for the next morning to get a first review of agent sessions in self-hosted Claude Managed Agents. Risk detection, the feature that flags risky sessions, starts a check at the moment an administrator enables it and moves to a daily schedule after that. People with the `developer` or `user` role can run a check too, just as `admin` can, though two checks never run at the same time. What a check cost stays visible to `admin` only.